# Case Study: A Furniture Retailer Tries Claude for Its Support Tickets

An online furniture shop sorted incoming tickets with a traditional ML model that was called from a Java service. Its engineers wanted to try Claude and began from Anthropic's ticket routing example, which classifies each ticket by intent, meaning its category.

Their first decision concerned the wrapper, the function that surrounds the call to Claude. The example function takes the ticket as a string and returns a summary and an intent. Anthropic advises teams with an existing ML automation to follow that automation's signature instead, so the engineers gave the wrapper the same inputs and outputs as their old classifier.

One developer had studied the Python version and searched the Java example for `classification_prompt` without success. Java shares its variable names with TypeScript, C# and Go: the prompt is `classificationPrompt` and the test-case label is `actualIntent`, where Python has `actual_intent`. The contractor who maintained the shop's PHP help center would see `$classificationPrompt` and `$actualIntent`.

The support manager liked the first few outputs and asked to switch over that week. The engineers explained that a routing prompt often needs testing and optimization before production, and that its quality is hard to know until it runs in a test production setting. They had already agreed on success criteria and thresholds, and the prompt had to be evaluated against them.

The evaluation could not start without test cases, so the team finished those first. It then tracked accuracy and cost per classification, the two key metrics of Anthropic's example. The manager was asked to list any other factors that mattered to her staff, because Claude might need to be assessed on those as well.